Thinking blocks are the parts of a Claude response that hold the reasoning done before the answer. Which blocks from earlier turns are kept in a conversation depends on the Claude model. Thinking also counts against the context window: earlier thinking blocks that stay in the conversation count as input. Thinking block clearing is the feature that frees the space they occupy.